A controller at a crypto fund tracks cost basis per coin rather than per wallet, and she wants to know how to route holdings to balance-sheet accounts. The tres-erp-rule-suggestions skill, part of the TRES Finance plugin for Claude Code, calls this by_asset mode. Its inventory rules, which decide which account holds an asset, use `asset_class` as the primary condition, and no wallet conditions are needed.

She would get one rule per significant asset class:

```
asset_class=Ether → inventory_account=<ETH account>
```

Small holdings need no rule of their own. The DEFAULT rule, the single catch-all allowed per integration, sets `inventory_account=<generic account>` as the fallback for low-volume assets. Her major coins therefore land in dedicated accounts, and the minor tokens fall through to the generic one.